Asana's shared Slack channel for product questions is where sellers and customer success staff ask about features as they launch. Before the company used its AI agents, which it calls AI teammates, the same questions were posted repeatedly and subject-matter experts were @-mentioned each time. Arnab Bose, Asana's Chief Product Officer, said in a September 29, 2026 Anthropic article that a searchable knowledge base wasn't practical because the answers are nuanced and they change. "You kind of need to have some amount of taste-making around what is the current state of the product," he said.